**Can I stop the email members get when I approve or deny more Claude usage?**

*Our own chat bot already tells people the outcome, and now they're hearing it twice.*

Yes. By default, Anthropic emails a Claude Enterprise member when their spend limit increase request is approved or denied. The Spend Limits API lets you suppress that email by passing `suppress_notification: true` on the call that resolves the request. It works on both endpoints:

```text
POST /v1/organizations/spend_limit_increase_requests/{id}/approve
POST /v1/organizations/spend_limit_increase_requests/{id}/deny
```

Your setup, where your own system notifies the member, is a typical reason to use it. Include the flag on each approve or deny call where you want the email skipped.